**Q: All of my plugin's dependencies are installed and nothing is blocked by policy, yet `claude plugin enable` still refuses. What else could stop it?**

Check whether a dependency has been turned off at a stronger scope. Claude Code enables a plugin's declared dependencies along with it, but the command fails when one of them is set to `false` at a scope with higher precedence than the target scope. An example is a dependency set to `false` in local settings while you enable the plugin at project scope.

You have two fixes: enable the dependency at that higher-precedence scope, or pass `--scope` so the command writes there. With a placeholder dependency named `helper`:

```bash
claude plugin enable helper --scope local
# or
claude plugin enable formatter --scope local
```